**Q: My users feel the whole wait, retries included, so shouldn't the latency column in my Claude API eval include everything?**

That total can be worth having, but it belongs in its own column. The model-latency column covers the final successful request only. Keep four things out of it: client-side retries, backoff sleeps, local queueing behind a semaphore (the concurrency limiter in your runner), and post-processing. These come from the code around the model, and including them makes whichever variant hit more transient errors look slower. If the end-to-end wait is useful to you, record total wall-clock time separately, so that each row carries both the model's latency and the full elapsed time.